During a weekend workshop, an instructor is live-coding a board-game rules helper: one saved persona with a system prompt, a few tools and a skill. An attendee, curious about how eligibility is divided up, asks whether HIPAA status is decided piece by piece. Would stripping the helper down to a model and a prompt change the answer?

The helper is built on Claude Managed Agents, which is in beta and requires the `managed-agents-2026-04-01` header. Managed Agents is not eligible for HIPAA, and that ineligibility applies to all Managed Agents sub-features. A trimmed agent configuration has the same status as a full one.

The instructor adds a contrast with zero data retention (ZDR). Managed Agents is also ineligible for ZDR, but that rule has an exception for self-hosted Managed Agents under Legacy ZDR. The HIPAA rule is stated for every sub-feature, with no such exception attached.